Coverage on a Compliance Access Key, meaning which organizations it can reach through Claude's Compliance API, is set at creation, so decide it beforehand. A key for a single organization is made on the API settings page in claude.ai and accesses that organization only. A key for the parent organization accesses every organization under the parent, and you create it under Centralized Management at admin.claude.com.